Running a task a single time from a chat and setting it up as an automation are both options in one Claude marketplace plugin for real estate agents, teams and brokerages. The listing's own wording is "once from a chat or as an automation." That phrase describes Zapier for Real Estate, which works leads and deals in Follow Up Boss, kvCORE and Lofty.